**Correcting a background agent in the middle of a long test run**

Marcus has a background agent in Claude Code running a slow integration suite. He realizes that the agent is about to work on the wrong module next and wants a correction to reach it soon. He does not want to lose the test run, so his habit has been to wait it out.

SendMessage, which delivers messages to agents, fits this case. Claude Code 2.1.317 (November 3, 2026) changed SendMessage so that a message to a running background agent arrives earlier. The agent's running command moves to the background, and it is not stopped.

On 2.1.317 or later, Marcus asks Claude to send the correction right away. The test command keeps going in the background while the agent receives the message. He runs `claude --version` to confirm that his installation includes the change.